Your own server receives the click first, whichever Claude button a user selects. Neither sample sends the user directly to Anthropic. A back-end route of yours starts the sign-in, and the sign-in button's sample reaches it with `href="/auth/claude"`. Another back-end route starts the Linked billing approval, and the Linked billing button's sample reaches it with `href="/claude/billing/link"`. This arrangement describes the buttons of Claude Platform OAuth, a Beta Service whose endpoints, parameters and behavior can change and which might not suit production use.